**I've built orchestrators before and usually need cleanup code for generated prompts. What does the Cookbook's Haiku recipe tell Opus so that its reply is usable as is?**

The request to Claude Opus 5.5 in the Claude Cookbook recipe "Using Haiku as a sub-agent" contains two instructions beyond the task itself. One describes what a sub-agent, a Claude Haiku 5.5 call, can see: only a single quarter's earnings report. The other restricts the reply to the prompt alone. The request text reads:

```
Based on the following question, please generate a specific prompt for an LLM sub-agent to extract relevant information from an earning's report PDF. Each sub-agent only has access to a single quarter's earnings report. Output only the prompt and nothing else.
```

The user's question follows that text. The recipe's Python code stores the response text as `haiku_prompt` and uses it directly as the sub-agent prompt.